Different systems in a plant record time in different ways, and the people who work there will not have considered it. One abstract question about the plant's clock is therefore not enough. For every data source in the export folder and every live connector, Claude is told to ask concretely which timezone the timestamps use and whether they carry their zone or are bare, then to record both answers for that system. These instructions make up Part 1 of the time interview in the Claude for Manufacturing plugin's `onboarding` skill.